**The `mcp__` prefix for logging tool calls**

The `mcp__` prefix on a content block's name identifies a call to a Model Context Protocol (MCP) tool, an external tool supplied by an MCP server, in Claude Agent SDK assistant messages. TypeScript code loops over `message.message.content` and also checks for the `tool_use` block type. Python code loops over an `AssistantMessage`'s `message.content`.

```typescript
if (message.type === "assistant") {
  for (const block of message.message.content) {
    if (block.type === "tool_use" && block.name.startsWith("mcp__")) {
      console.log("MCP tool called:", block.name);
    }
  }
}
```

```python
if isinstance(message, AssistantMessage):
    for block in message.content:
        if hasattr(block, "name") and block.name.startswith("mcp__"):
            print("MCP tool called:", block.name)
```